`data.id` in a Claude Managed Agents (beta) webhook payload names the resource to fetch, for example a session ID beginning `sesn_`. It sits beside `data.type`, `data.organization_id`, and `data.workspace_id`. The other ID, the top-level `id` beginning `whe_`, identifies the event itself and sits beside `"type": "event"` and `created_at`. All event types use this layout, and handlers switch on `data.type`, not on the top-level `type`.

```json
{
  "type": "event",
  "id": "whe_9d5c1f7e...",
  "created_at": "2026-03-18T14:05:22Z",
  "data": {
    "type": "session.status_idled",
    "id": "sesn_01XYZ...",
    "organization_id": "8a3d2f1e-...",
    "workspace_id": "c7b0e4d9-..."
  }
}
```